**`claude_tag` and `science` in `BetaAnalyticsUsageCostProductFilter`**

`BetaAnalyticsUsageCostProductFilter` lists publicly documented product surfaces in the Claude platform's beta organization Analytics API. Among its values, `claude_tag` is Claude Tag, the Claude product in Slack, and `science` is Claude Science. One caveat applies to `science`: use of the Claude Science plugin in chat and Cowork can be reported under `chat`, `cowork` or `chat_cowork_unified` instead.